**Reviewing a teammate's cURL script for Google Cloud**

Three questions catch an incomplete port from the Claude API to Claude Models on Google Cloud (Anthropic managed). Does the address still begin with `https://api.anthropic.com`? It should be the project-scoped base URL. Is the workspace named in an `anthropic-workspace-id` header? The ID belongs in the URL path. Is an `x-api-key` header present? Delete it, because the request authenticates with a Google access token sent as `Authorization: Bearer`.